**`str_replace` and the exact-match requirement**

Among the commands of Claude's text editor tool (`str_replace_based_edit_tool`, Claude Messages API), `str_replace` handles precise edits. It works on the file at `path` and puts `new_str` where `old_str` was.

```json
{
  "command": "str_replace",
  "path": "primes.py",
  "old_str": "    limit = 100",
  "new_str": "    limit = 200"
}
```

One pitfall applies: `old_str` must match the file's text exactly. The four leading spaces in this example are part of the match, because whitespace and indentation count like any other character.